**Quick sanity check from someone new to async Python: if I give `AsyncAnthropic` a file path to upload, who reads the file, and is the call shaped differently from the sync version?**

The SDK reads it, and the shape is unchanged. For file uploads, the async client in the Anthropic Python SDK has the exact same interface as the synchronous `Anthropic` client. Hand it a `PathLike` instance, such as a `pathlib.Path`, and the file's contents are read asynchronously, automatically:

```python
import asyncio
from pathlib import Path
from anthropic import AsyncAnthropic

client = AsyncAnthropic()


async def main() -> None:
    await client.files.upload(
        file=Path("/path/to/file"),
    )


asyncio.run(main())
```

You don't need to load the bytes yourself beforehand. The other accepted forms, a `(filename, content, content_type)` tuple or a `BinaryIO` file-like object, are available on the async client too.